**In Go, is `Events.Send` on a Claude Managed Agents session only for user messages, or does my custom tool's output travel that way too?**

Tool output goes through the same method, because a custom tool result is itself an event. Choose the `OfUserCustomToolResult` variant of `anthropic.BetaManagedAgentsEventParamsUnion`, place it in the `Events` slice of `anthropic.BetaSessionEventSendParams`, and pass that to `client.Beta.Sessions.Events.Send` along with the session ID.

```go
_, err = client.Beta.Sessions.Events.Send(ctx, session.ID, anthropic.BetaSessionEventSendParams{
    Events: []anthropic.BetaManagedAgentsEventParamsUnion{{
        OfUserCustomToolResult: &anthropic.BetaManagedAgentsUserCustomToolResultEventParams{
            CustomToolUseID: "sevt_abc123",
            Content: []anthropic.BetaManagedAgentsUserCustomToolResultEventParamsContentUnion{{
                OfText: &anthropic.BetaManagedAgentsTextBlockParam{Text: "All 42 tests passed."},
            }},
        },
    }},
})
```

`CustomToolUseID` is the ID of the `agent.custom_tool_use` event being answered. Before any of this, check that call's `evaluated_permission`: confirm an `ask` before running the tool, and never run or answer a `deny`.